**Q: Last month we archived a batch of old schedules on self-hosted Claude Managed Agents. If we roll back to a backup taken before that, they stay archived, correct?**

Incorrect, and it can set agents running that you meant to stop. A restore undoes any pauses and archives made after the backup was taken. Scheduled deployments, which start agent sessions at set times, return to the state that the backup holds, so the ones you archived last month can start running again.

The order of steps matters: restore the backup, pause the restored schedules, and only then start a server.